Resuming a subagent or starting a `/subtask` fork in Claude Code goes ahead even when the session is already at its cap on simultaneous subagents, although each such run adds to the tally. Agent team teammates and workflow agents add nothing to that tally, and an Ultracode session has an exemption from the cap. These are the special cases of Claude Code's concurrent subagent limit.